`fast-mode-2026-02-01` is the beta header to drop, if you send it, when moving a Messages API request to standard speed on Claude Opus 5.6. Remove the `speed` parameter as well (`Speed` in C# and Go). For Claude Managed Agents, the edit is in the agent's `model` object, where `speed` is taken out. A Messages API body at standard speed has no speed field:

```json
{
  "model": "claude-opus-5-6",
  "max_tokens": 4096,
  "messages": [{ "role": "user", "content": "..." }]
}
```